Step one in a solar-panel installer's draft checklist says "decrypt the database copy to disk", and step two says "import it somehow". The company's quoting agents run on self-hosted Claude Managed Agents on Kubernetes, where the backup test does both in a single pipe.

Once the second database, `<database>_restored`, exists, the `age` encryption tool decrypts the dump and hands it to `pg_restore` with `PGSSLMODE=require` set:

```bash
age -d -i cma-backup.agekey cma_server-<old-version>.dump.age \
  | PGSSLMODE=require pg_restore -d '<connection-string-for-restored-database>' --no-owner --exit-on-error
```

Replace `cma-backup.agekey` with the path of the backup key and `cma_server-<old-version>.dump.age` with the path of the backup. The `pg_restore` binary has to have the same major version as the database server. The connection string names `<database>_restored` and carries no password, since the command asks for one. A load with no error means that the backup passes.